Late in the day, a programmer has one type error left before his pull request to the Anthropic Python SDK passes its checks, and a one-line comment would make the complaint disappear. The CLAUDE.md in the anthropic-sdk-python repository advises against reaching for it, under the rule "Rarely silence a checker."

In this SDK, the document says, a `# noqa`, `# pyright: ignore` or `# type: ignore` usually means the code is doing something wrong. The first step is therefore to fix the code or its types. Suppression is for the case where the checker is the one that is wrong, and then the contributor follows the rules under Typing in the same document. He can recheck his fix with `./scripts/lint`, which runs ruff, pyright in strict mode and mypy among its checks.